**Before and after: Claude's three tabs compared with the Plugins page**

Anthropic's Claude changelog described a move from several tabs to one page for plugins, skills, and connectors. Setting the earlier arrangement beside the current one shows what differs and what carried over.

*The earlier arrangement.* Skills, Connectors, and Plugins each had a tab of their own in Claude.

*The current arrangement.* A single Plugins page now holds all three kinds of item. It is organized in three ways. Ordering comes into play at the top of the list, where a user's own plugins appear first. Filtering handles the division by kind: quick filters reduce the list to skills or to connectors. Labeling applies to public plugins, which carry one of two labels, Verified or Community.

*What stayed the same.* The changelog states that anything a user had already installed stayed installed when the three tabs gave way to the one page.

*Where the current arrangement applies.* Claude offers the Plugins page on its Free, Pro, Max, and Ultra plans. A person on the Free plan and a person on the Ultra plan both have the page, with their own plugins listed ahead of the rest, filters for skills and connectors, and the Verified or Community label on public plugins.